**Before acting on an `external_storage.failed` request**

An incoming request that says one of your buckets failed Anthropic's daily check shouldn't be trusted until its signature is verified. Do that check with the signing secret of the endpoint that received it. Every organization webhook delivery (Claude API, beta) includes `webhook-signature`, `webhook-timestamp`, and `webhook-id` headers. You don't need an Anthropic-specific verifier: the deliveries conform to the Standard Webhooks specification, so whichever Standard Webhooks library suits your stack will work.